The invention-intake skill in Anthropic's claude-for-legal ip-legal plugin names three green flags (✓) for its novelty screen. A new mechanism is a new way of doing the thing rather than a new application. A new combination qualifies when it produces an unexpected result and not just an additive one; the skill cautions that "faster," "smaller" and "cheaper" are sometimes unexpected and sometimes obvious. The third flag is solving a problem that the field had not solved, where the disclosure explains why prior approaches failed and how this one does not.